Two clients are needed in one specific setup. Most of the app's Claude Messages API traffic relies on the SDK to resend refusals to other models, while a few calls set the `fallbacks` parameter. Those few calls error out on a client that has the retry middleware attached, so they belong on a client built with no middleware, such as `Anthropic()` in the Python SDK. The retry middleware in question is client-side fallback, currently in beta and named `BetaRefusalFallbackMiddleware` in Python.